**How to plan a short window with Claude Tag read-only mode off**

Claude Enterprise organizations that use the Claude Tag API (beta, header `experimental-claude-tag-2026-10-21`) can keep read-only mode on to refuse certain manual changes in claude.ai and Slack. Some work can't be done until the mode is lifted.

**1. Confirm that you need the window.** It is required when a change is refused by hand and also unavailable through the API, which for these changes is true with the mode on or off. Examples:

- a refused setting change on the Slack defaults (Claude Tag's **Slack** page in claude.ai), such as editing `guest_policy` there
- disconnecting a workspace or Enterprise Grid
- attaching a Bundle (a set of access such as repositories and credentials) to a group direct message

**2. Book an organization owner.** An owner must be the one to turn the mode off. Owner status doesn't remove the need for the window, because refusals apply to owners too while the mode is on.

**3. Batch the work.** Collect every pending change of this kind so that the mode is lifted once.

**4. Account for the exposure.** While the mode is off, people can replace any setting or Bundle attachment, including those unrelated to your task. Record the values you intend to keep before you begin, and tell other administrators when the window opens and closes.

**5. Make the changes and turn the mode back on.**

**6. Compare and reapply.** Check the configuration against your record, and set again through the API anything it manages that someone replaced. The later change wins, so your new write takes effect. The same rule means that an allowed manual change made afterward can replace it again, even with read-only mode restored.